`context-1m-2025-08-07` stopped having any effect on Claude Sonnet 4.5 and Claude Sonnet 4 on April 30, 2026, when Anthropic retired the 1M token context window beta for those two models. Requests to them that exceeded the standard 200k-token context window returned an error from then on. Developers who needed 1M tokens were pointed to Claude Sonnet 4.6 or Claude Opus 4.6, which include it at standard pricing with no beta header.